Memory, voice and file creation were among the features that reached the Claude apps in the months before late November 2025, and Anthropic argued that their combined effect was to make Claude a thinking partner. The company set out this view on November 20, 2025, in a piece titled "What's new in Claude: Turning Claude into your thinking partner."